**Remove from organization** takes a catalog source, such as Anthropic's directory or a partner catalog, out of a Claude Team or Enterprise organization so that members stop seeing its plugins. To use it:

1. Open **Marketplaces** in **Organization settings**.
2. Find the row with **Catalog** under its name. Its **Sync** column reads **Managed by Anthropic**, or **Managed by** followed by the partner's name.
3. Open the menu at the end of that row and select **Remove from organization**.
4. In **Remove source**, select **Remove** to confirm.